**Same notes, different block type**

Whether an agent's between-call notes are returned as thinking blocks on the Claude API depends on the model in use. A developer who intends to save output tokens by telling the agent to skip those notes needs to know which case applies, so reading the target model's migration notes comes before editing the prompt. The models that return the notes as thinking blocks are the ones that write progress updates, and the Thinking documentation names them.